**Q: Which Pipe17 connector tools actually do something, as opposed to looking things up?**

A: Among the tools named on the Pipe17 connector's Claude marketplace listing, the action tools include these three:

```
cancel-order
create-sales-order
fulfill-order
```

They line up with actions the listing says Claude can take in Pipe17, the order management system: cancelling orders, creating sales orders and recording fulfillments. The listing also says Claude can update orders. For cancellations it describes a safeguard: the process starts with a summary of what will change, and Claude asks you to confirm before going ahead. Lookup tools on the listing carry names starting with `get-`, such as `get-order` and `get-inventory`.